Luis has wrapped his bakery chain's sales query as a tool on his own server. The query runs, and he now needs to know the minimum his server must send back and what else it may include.

For the Model Context Protocol (MCP), version 2026-07-28, the result a server returns for `tools/call` is a `CallToolResult`:

```ts
interface CallToolResult {
  _meta?: ResultMetaObject;
  resultType: string;
  content: ContentBlock[];
  structuredContent?: unknown;
  isError?: boolean;
  [key: string]: unknown;
}
```

Only two fields are required. `resultType` is a string, and `content` is an array of `ContentBlock` objects that represent the unstructured result of the call. Luis may add `_meta` (a `ResultMetaObject`), `structuredContent` or `isError`, and the index signature allows additional string keys. Because `content` is required, a result made of `structuredContent` alone does not match the type.